How analysts view a stock ahead of its earnings is captured in two steps. Recent upgrades and downgrades, the range of price targets and bull/bear thesis summaries come from the Kensho search "[TICKER] analyst ratings price target upgrades downgrades". Key debates, bear arguments and swing factors for the upcoming earnings print come from "[TICKER] risks bear case concerns investors". Claude is directed to run both by Phase 4 of `earnings-preview-single`, a skill in the partner-built S&P Global plugin of Anthropic's anthropics/financial-services GitHub repository.